An experiment script at a real estate startup tries hundreds of schema variants for extracting property features. Soon the production app, whose single schema has worked for weeks, begins returning 429 errors too.

Both use JSON outputs on the Claude API, where the API compiles a request's JSON schema before Claude runs. The error is a 429 `rate_limit_error` carrying the code `schema_compilation_rate_limit_exceeded`. It means the organization has used up its share of compile time, and sending many different schemas is one way to do that. Once this happens, even a schema that was compiled earlier can receive the error, which explains the production failures.

The startup can retry later or cut the number of distinct schemas it sends. On Amazon Bedrock and on Claude Models on Google Cloud (Google managed), the same situation returns a 529 error in place of the 429.